**Q: Our self-hosted Claude Managed Agents stack has an extra egress Compose file and a custom project name. How do I account for those during a database restore?**

Set both as environment variables in one terminal, and run every `docker compose` command of the restore from there.

For extra files, put the complete list in `COMPOSE_FILE`. That means more than the extras: `docker-compose.yml` belongs in the list, and so does `docker-compose.override.yml` if you have one. With an egress file, it looks like this:

```bash
export COMPOSE_FILE=docker-compose.yml:docker-compose.egress.yml
```

For the project name, export your custom name as `COMPOSE_PROJECT_NAME`. Each setting is conditional: the first is for stacks with extra Compose files, and the second is for stacks with a custom project name.